# Reply to a request to turn on page scripting

A colleague asked for `javascript_exec` in the catalog-checking agent, which uses Claude's browser use tool (`browser_toolset_20260801`). This is the answer.

The change itself is small. The toolset entry has a `configs` object keyed by member name, where each value accepts `enabled` and `defer_loading`. Anything not listed stays at its default: `defer_loading` is `false`, and `enabled` is `true` for all members except `javascript_exec`, `file_upload`, `read_console` and `read_network`. So one line does it:

```json
{
  "type": "browser_toolset_20260801",
  "configs": { "javascript_exec": { "enabled": true } }
}
```

Our executor, the code that runs Claude's browser calls, would then have to implement the member. It takes the JavaScript in `text`, runs it in the page, and sends back the value of the last expression as text. Claude writes something like `document.title`, an expression, and not `return document.title`.

The default is off for a security reason. Like `file_upload`, this member widens what a manipulated page could make Claude do, so either one belongs in a deployment only when the executor implements it and the task needs it. Script run this way can reach whatever the page can: its cookies, its storage and same-origin requests.

Approval depends on four conditions:

1. The browser session carries no credentials. The catalog agent currently signs in to the vendor portal, so that flow can't have the member.
2. The domain allowlist stays enforced.
3. Returned values are handled as untrusted input.
4. All code Claude emits is logged.

For the signed-in flow, the default members `read_page`, `find` and `get_page_text` remain available for reading the page. For the public catalog pages, a separate credential-free session that meets the other three conditions can enable the member.